Three bug reports reach the developer of a school-yearbook caption tool in one week, each with a different Claude API status: 402, 403 and 413. Her first instinct is a single "try again" button for all three.

The button would not help, since none of these errors is retryable. Each one names a different thing to change:

- **402 `billing_error`** signals a billing or payment problem.
- **403 `permission_error`** means the operation is not allowed for the credential that made the call. The organization's access and workspace settings in the Console are the place to check.
- **413 `request_too_large`** means the request exceeds size limits. Image data that is too large is one cause, so the tool should compress or resize the class photos before sending them.

She replaces the button with three separate messages, each routed to whoever can fix that cause.